**Q: Is there a special attachment field for files in Claude's Message Batches API, or how does the PDF get in?**

The PDF goes in as a `document` content block, the very same one that an ordinary Messages API call uses. Put it in the `content` list of a `user` message, ahead of the `text` block that carries your prompt. In Python, with `pdf_data` holding the base64-encoded file:

```python
messages = [
    {
        "role": "user",
        "content": [
            {"type": "document", "source": {"type": "base64", "media_type": "application/pdf", "data": pdf_data}},
            {"type": "text", "text": "What are the key findings in this document?"},
        ],
    }
]
```

That `messages` list then goes under `params` in a batch entry, next to `model` (for example `claude-opus-5-6`) and `max_tokens`, while `custom_id` labels the entry. Placing the PDF before the text matches the recommended ordering for PDF requests to Claude.